Three years after her son's genetic test came back without a cause, a mother reads that scientists keep finding new disease genes and asks why nobody has looked at his results again. Professor Daniel MacArthur of the Centre for Population Genomics called this a compounding problem in genetic diagnosis. If a first test gives no answer, a family may wait many years before it is analyzed again, even though new disease genes are published every week. The answer might have been available for a couple of years, he said, without anyone having the time or capacity to look. MacArthur said his team was building AI tools to change this, aiming to give families answers "not in years or even weeks, but ideally in hours."